**I'm new to this and just set up my first vault through the Claude API. How do I put a credential into it, and then check what's in there?**

Credentials in the Claude API's beta Vaults API live under the vault that holds them, so both calls need that vault's ID in the path. To create a credential, send a POST to the vault's `credentials` path. To list the vault's credentials, send a GET to the same path:

```
POST /v1/vaults/{vault_id}/credentials
GET /v1/vaults/{vault_id}/credentials
```

Replace `{vault_id}` with the identifier of your vault. The pair mirrors how vaults are created and listed, which is with POST and GET on `/v1/vaults`.